**Design note: what eager input streaming asks of a Python client**

Adding `"eager_input_streaming": True` to a user-defined tool in a Claude API request, at the same level as `name`, `description` and `input_schema`, lets long arguments flow out during generation. A `write_file` call with a big `contents` string becomes visible early: while iterating `client.messages.stream()` in the Anthropic Python SDK, each `input_json` event delivers its fragment in `event.partial_json` right away, just as `text` events deliver `event.text`.

In exchange, the server stops validating the input. A manual loop has to recognize three kinds of bad input, and each is detected at a different place.

1. **Unparseable JSON.** The stream iterator raises `ValueError`, so the `try/except` encloses the streaming block. The `tool_use` block never finished and has no ID to reply to, which leaves re-issuing the turn as the response.
2. **Input cut off by the token limit.** The final message has `stop_reason == "max_tokens"` and contains `tool_use` blocks. The partial input parses as a valid object, so the stop reason is the signal. Do not execute it; repeat the request with a higher `max_tokens`.
3. **Malformed JSON that parsed anyway.** The tolerant parser can produce a shortened or mistyped value, and `block.input` needs checking. Here a complete block with an ID exists, so the loop skips the tool and reports the problem to Claude:

```python
args = block.input
if not (isinstance(args, dict) and isinstance(args.get("path"), str)
        and isinstance(args.get("contents"), str)):
    tool_results.append({
        "type": "tool_result",
        "tool_use_id": block.id,
        "is_error": True,
        "content": json.dumps({"INVALID_JSON": json.dumps(args)}),
    })
```

The error content is a JSON string whose `INVALID_JSON` key holds the serialized arguments as the SDK parsed them.